# Design note: a status table for Claude API telemetry destinations

**Goal.** An internal page shows one row per telemetry destination in our Claude API organization, with its trace settings next to its delivery record.

**Data source.** The page calls List Telemetry Destinations, `GET /v1/organizations/telemetry_destinations`. The endpoint already orders destinations newest first, so the table keeps that order. The request sets `limit=1000`, the highest value allowed (the range is 1 to 1,000 and the default is 20), and it still follows `next_page` until that field is null.

**Columns.** Field names follow the endpoint's example response.

| Group | Fields |
|---|---|
| Identity | `id`, `display_name`, `endpoint_url` |
| Status and scope | `state.type`, `workspaces.type` |
| Trace settings | `traces.enabled`, `traces.content_mode`, `traces.endpoint_url`, `traces.max_content_bytes` |
| Delivery record | `delivery_health.traces.last_success_at`, `delivery_health.traces.last_error_at`, `delivery_health.traces.last_error` |

**Naming decisions.** Two pairs of fields look alike and need distinct labels. A destination has a top-level `endpoint_url`, and its `traces` object has another `endpoint_url`, so the columns are titled "Endpoint" and "Traces endpoint". Likewise, `state` can read `{"type": "enabled"}` while `traces.enabled` is a separate boolean, and each gets its own column.

**Display of values.** The page prints `traces.content_mode` as returned, for example `"metadata_only"`. The two timestamps `last_success_at` and `last_error_at` sit side by side so that a reader can compare them, and the `last_error` text follows them in the same row.